A bug fix went into the measurement-conversion helper at a custom cabinetry shop, and direct tests of that helper pass. Orders routed through the main design assistant still show the old mistake.

Both are agents in Claude Managed Agents (beta, `managed-agents-2026-04-01` header). The design assistant names the helper in a `predefined_agents` list, which sits under `subagents` or `workflows` in its `multiagent` configuration. Updating the helper created a new version of the helper, but it changed nothing in the agents that list it. The design assistant keeps referencing the version that it already had.

The fix is a second update, this time to the listing agent: update the design assistant and include the `predefined_agents` list so that it references the helper's new version. A list that is sent replaces the stored one, so it should contain every helper the assistant still needs.